**Computer use on macOS in Claude Code**

Computer use in Claude Code changed in version 2.1.340 for macOS 15 or later: it works in the background, so the user can keep using the Mac at the same time. Anyone who prefers the earlier behavior can go back by opening `/config` and changing the option called "How Claude uses the apps you allow".